The page for Anthropic's webinar "Enterprise Transformation with Claude on AWS: Paths to Production" says that most enterprises end up running more than one of the paths to Claude on AWS. The webinar, it says, covers which path fits which workload and why companies combine them, and shows what Claude Code looks like live on each path. It also covers how real customers chose, what they were solving, and what shipped.